**Comparing the two sign-in settings for Claude's saved logins**

Claude's saved logins, announced in beta on Dec 18, 2026, let Claude's cloud browser sign in to a site with a login the user stored earlier. A saved login can work in one of two ways: the default, or a setting called "Always allow."

| | Default | "Always allow" |
|---|---|---|
| How it applies | In effect unless changed | Set by the user for a login |
| Sign-in approval | The user approves each sign-in | Claude can sign in without asking in most cases |
| Password protection | Locked with the user's passkey | Anthropic holds the encryption key and can open the password |

The default puts the user in the loop every time: the password stays locked with the passkey, and no sign-in proceeds without approval. "Always allow" removes that prompt for most sign-ins, though not necessarily all, since Anthropic's wording is "in most cases." The condition attached is that, for logins set this way, the encryption key is held by Anthropic, which can open the password.

One part of the design is described for saved logins in general. The browser does the work of entering the password, and Claude is not shown password fields. That statement concerns what Claude sees, which is a separate question from who holds the encryption key.